**Typical breakout room role combinations in the Zoom Windows Meeting SDK**

Host, co-host and regular participant each typically hold a different mix of breakout room roles in the Zoom Windows Meeting SDK, where a user can have several roles at once. The partner-built Zoom plugin's guide in Anthropic's knowledge-work-plugins repository lists these combinations:

- **Host**: Creator + Admin + Data
- **Co-host**: Admin + Data
- **Regular participant**: Attendee + Data

These are given as typical combinations, and the Assistant role appears in none of them.